Requests that worked earlier in a session can begin to fail with status 401 while you set up an Amazon S3 bucket for a workspace's Sealed Safety Data through the Admin API. In Enterprise Frontier Safeguards customer-owned storage, which is in beta, the response to that error is to obtain a fresh credential, because the `org:admin` access token does not last long. Switching between cURL, the `ant` CLI, and the SDKs changes nothing here, as all of them use that short-lived token. Put the replacement in `ANTHROPIC_AUTH_TOKEN` and send the request again.